Third Bridge describes its MCP, the integration offered through its plugin in the Claude marketplace, as something that instructs large language models (LLMs) to query insights from the Third Bridge database into their systems. By Third Bridge's account, the MCP does this systematically and securely. Third Bridge also claims two results for users: streamlined workflows and improved output.